After a twelve-hour night shift, a nurse has little patience for looking up each ingredient of her dinner. On most mornings she also eats exactly the same breakfast and dislikes entering it from scratch.

The Levels connector for Claude gives her two ways to record food in Levels, the service that links her continuous glucose monitor, food logs and lab results. In the first, she describes the meal in the chat, for example a bowl of rice with chicken and broccoli, and Levels identifies the foods and the macros, meaning the macronutrients. The identification is done by Levels. In the second, she logs a past meal again item for item, so the new entry contains the same foods as the earlier one. The description suits the new dinner, and the repeat suits the usual breakfast.